Olu, the Primary Owner of a Claude Enterprise organization, is puzzled by two members. One designer has a personal monthly cap and also belongs to a group with a different cap. A new contractor has neither. Olu wants to know what will actually stop each of them.

Claude Enterprise resolves overlapping spend limits in a fixed order. A member's individual spend limit applies first, and their group spend limit comes after that. The designer is therefore held to her individual amount.

The contractor's case depends on whether a seat-type default exists. With no individual limit, no group limit and no seat-type default, he has no spend limit of his own. His usage is still bounded, because the organization spend limit and any pooled group budget (a shared monthly amount for a group) continue to apply. To cap him personally, Olu can set an individual limit.